Diego, a platform engineer at a media company, sees a role-change job fail with HTTP status 403. His logs record only the status number, so he can't tell one kind of refusal from another.

The job calls the Claude API's beta Update User endpoint, `POST /v1/organizations/users/{user_id}`, which changes a member's organization role. One error specific to this endpoint is `sandbox_egress_restricted`, returned with HTTP status 403. That code appears in the response body as the value of `error.details.error_code`, so Diego should parse the body and log that field alongside the status.

His error handling shouldn't assume that every failure carries this code, however. Like any method, Update User can also return the general HTTP errors of the Claude API, so the job needs a path for those as well as a check for `sandbox_egress_restricted`.